**During our A/B test, conversations bounce between `claude-fable-5` and `claude-fable-5-2`. Same model family, so the reasoning survives in both directions, right?**

Only in one. Claude Fable 5.2 can read thinking blocks that Claude Fable 5 wrote, so a conversation moving from `claude-fable-5` to `claude-fable-5-2` keeps its earlier reasoning. Claude Fable 5 can't read Claude Fable 5.2's blocks. On the way back, the API drops them, the request succeeds, and the turn runs without Claude Fable 5.2's reasoning.

The same loss applies if a router or fallback in your setup sends a Claude Fable 5.2 conversation to Claude Opus 5.5: the turns after that switch run without Claude Fable 5.2's thinking blocks.